**Wrapping user text for a TypeScript prompt generator**

To send a line of user text into an open Claude Agent SDK session from TypeScript, the async generator given to `query()` yields an object around that text. The string goes in `message.content`, next to `role: "user"`. The outer object carries `type: "user"` and `parent_tool_use_id: null`.

```typescript
{ type: "user", message: { role: "user", content: "..." }, parent_tool_use_id: null }
```

The type of this object is `SDKUserMessage`, imported from `@anthropic-ai/claude-agent-sdk`.